Diego, a platform administrator, is about to route scan notifications to his team's ticket queue. His plan is to start with one pilot project and widen the same setup to every project after a month.

That plan doesn't work for a Claude Code Security outbound webhook, because its scope can't be changed after creation. The scope sets which scan projects in the workspace the webhook covers: `single_project` (one project, shared or private), `organization_shared_projects` (any project while it is shared with the organization) or `all` (any project, shared or private). Diego has to settle on the coverage before he creates the webhook.

The chosen value is recorded in the `scope` field of the `claude_code_security_webhook_created` activity in the Claude Compliance API feed, `GET /v1/compliance/activities`. Records written before that field was introduced don't include it.